**Q: Have my Zoom S2S credentials. How do I get a token?**

For Server-to-Server (S2S) OAuth, send a POST request to `https://zoom.us/oauth/token`. The authentication-flows guide in the partner-built Zoom plugin, in Anthropic's knowledge-work-plugins repository, shows it this way:

```bash
curl -X POST "https://zoom.us/oauth/token" \
  -H "Authorization: Basic $(echo -n 'CLIENT_ID:CLIENT_SECRET' | base64)" \
  -H "Content-Type: application/x-www-form-urlencoded" \
  -d "grant_type=account_credentials&account_id=ACCOUNT_ID"
```

The `Authorization` header holds the word `Basic` followed by your client ID and client secret, joined with a colon and base64-encoded. The content type is `application/x-www-form-urlencoded`. In the body, `grant_type` is `account_credentials` and `account_id` is your Account ID. Replace the three uppercase placeholders with the values from your Zoom app.